`version` is optional in two separate places in Claude Managed Agents, and it means something different in each. On an agent update (`POST /v1/agents/{id}`) it is an optimistic concurrency check: the value is compared with the agent's current version, and a mismatch returns a 409. In the agent reference used to create a session (a stateful interaction with an agent), it selects which version the session runs, as in this Python SDK call:

```python
session = client.beta.sessions.create(
    agent={"type": "agent", "id": agent.id, "version": agent.version},
    environment_id=environment_id,
)
```